Beekeepers log hive inspections in a TypeScript web app, and its builder wants Claude Opus 4.6 on Amazon Bedrock to turn the notes into weekly summaries. He isn't sure which npm package speaks to Bedrock or whether the version matters.

Anthropic's package for the `bedrock-runtime` endpoint is `@anthropic-ai/bedrock-sdk`, and he should install major version 0:

```bash
npm install @anthropic-ai/bedrock-sdk@0
```

The `@0` suffix selects the last major version before API version `2026-10-21`. The latest SDK sends that API version by default, and Claude models numbered 4.6 or lower don't support it on Bedrock, where it can produce a 400 error.

If he also wants to run Anthropic's example that lists the available models, a second package is required, AWS's own Bedrock client:

```bash
npm install @aws-sdk/client-bedrock
```